**I assume that even with Tseha connected, Claude still works out our component names and props from its training data. Is that right?**

Not according to Tseha's listing in the Claude marketplace. It says that with Tseha connected, Claude queries it for live, organization-specific information before writing any code. That lookup is meant to replace guessing from training data, and the listing names three things that would otherwise be guessed: component names, props (the inputs a UI component accepts) and design values. The order matters in that description, since the query comes first and the code is written afterward. This is the listing's account of how the two work together.